A developer who wants 256-dimensional vectors from Voyage AI's `voyage-code-4`, which produces 1024 dimensions by default, can ask for the smaller size at request time. That is possible because the model's vectors pack coarse-to-fine representations into one vector, a design known as Matryoshka embeddings and shared by Voyage AI models offering several output dimensions. The argument to pass is `output_dimension`, shown here with the `voyageai` Python package:

```python
import voyageai

vo = voyageai.Client()
result = vo.embed(
    ["Sample query"], model="voyage-code-4", input_type="query", output_dimension=256
)
print(result.embeddings[0])
```